A hiking-route planner crashes whenever Claude looks up trail closures on the web. Its stream parser treats a piece of content that opens and then closes, with no update in between, as a protocol error.

That sequence is valid in a Claude Messages API stream. A content block has a `content_block_start`, any number of `content_block_delta` events, and a `content_block_stop`, and that number can be zero. These blocks arrive whole, with no deltas:

- server tool results, such as `web_search_tool_result`
- the `fallback` block at each model boundary of a server-side fallback
- `redacted_thinking` blocks, unless the request asks for token estimates

The planner's crash comes from the first case. Its parser should accept a stop directly after a start and keep the block, instead of waiting for a delta before treating the block as real.